**Is the 100 kB memory limit 100,000 characters?**

*I read that a memory in a Claude API memory store maxes out at 100 kB, so I'm capping my strings at 100,000 characters. Good enough?*

Not reliably, because the limit is counted in bytes. In the Claude API's beta memory stores, a memory's `content` is UTF-8 text with a maximum size of 100 kB, which means 102,400 bytes. A character can take more than one byte in UTF-8, so a string under 100,000 characters may still be too large. Measure the encoded length before calling `POST /v1/memory_stores/{memory_store_id}/memories`, as in this Python check:

```python
assert len(content.encode("utf-8")) <= 102_400
```

The memory object that comes back reports its size in the same unit, UTF-8 bytes, in `content_size_bytes`.